**Q: mcpdo keeps reusing my old tokens. How do I make it sign in from scratch?**

`mcpdo`, the MCP Inspector's experimental connection client, offers one option at connect and one at disconnect:

```bash
mcpdo connect my-server --relogin        # short form: -r
mcpdo disconnect my-server --clear-auth  # short form: -c
```

`--relogin` clears that server's stored tokens before connecting, so it signs in fresh if the server requires auth. It works for HTTP/SSE servers only. `--clear-auth` closes the connection and also clears its stored tokens, which means the next `connect` signs in fresh.